Carrying a coding task through many steps as an agent, instead of suggesting code one line at a time, is what set Claude apart from the earlier coding tools that were falling short for World Wide Technology's engineers. WWT started with Claude in February 2026, in the period of Claude Opus 4.5. Engineers could "actually start to use agent coding, and not just line-by-line autocomplete," said the Senior Director responsible for WWT's AI Center of Excellence, Marc DeSantis, in Anthropic's case study.